**If a Claude request turns thinking off, does it fall outside zero data retention?**

No. Turning off thinking is eligible for zero data retention (ZDR). The applicable endpoint is `/v1/messages` with the `thinking` parameter, which is the Claude Messages API call where you set `thinking.type` to the value your model accepts, such as `"disabled"` on Claude Haiku 5.5 or `"between_tools"` on Claude Sonnet 5.5.

The eligibility has one qualification: restrictions apply to Covered Models. Find out whether the model you call is a Covered Model before you treat the request as eligible without limits.